**Could someone show me an actual request? I have a tenant usage key and want October 2026's cost for each of our Claude for Government organizations.**

A tenant usage key (beta) uses the same paths and headers as the regular Analytics API. This request returns each organization's estimated cost for October 2026:

```http
GET https://<claude-for-government-host>/gateway-api/v1/organizations/analytics/cost?starting_at=2026-10-01T00:00:00Z&ending_at=2026-11-01T00:00:00Z&group_by[]=organization_id
x-api-key: <your-tenant-usage-key>
anthropic-beta: analytics-usage-cost-2026-08-24
```

Both dates are at midnight UTC, as these keys require, and `group_by[]=organization_id` splits the rows by organization. The key goes in the `x-api-key` header. To find your full address in place of the host placeholder, along with a sample curl command, open **Settings > Admin API keys** in the tenant admin portal.